A marketing operations manager adds a skill called `brand-voice` to a Plugin in his organization's library marketplace. The upload is refused with HTTP 409, although no skill of that name appears in anything the API lists for him.

This is a defined refusal of Create Plugin Version (`POST /v1/organizations/plugins/{plugin_id}/versions`) in the Claude Plugins API for Claude Enterprise organizations. When the Plugin is in the organization's library marketplace, a version that adds a skill with the name of an organization skill that this API does not list is rejected with a 409 and `error_code` `skill_name_taken`. That explains why his search found no conflict.

In the response body, `error.details.error_code` holds `skill_name_taken`, and `details.skill_name` holds the conflicting name. He reads that name, gives the Plugin's new skill a different one, and uploads the version again.